**`ant auth login` or Workload Identity Federation**

`ant auth login` and Workload Identity Federation are two ways to authenticate to the Claude API, each matched to a place where code runs. The first, a sign-in through Anthropic's `ant` CLI, is recommended for local development. The second is what to set up instead when the code runs in CI or on a server that has an identity provider. Other authentication options exist too, such as an API key.